**Design note: showing "queued" status for events sent to a Claude Managed Agents session**

*Goal.* Our Python service sends events to a Managed Agents session, and the interface should show whether each one is still waiting or has been handled.

*Transport.* Managed Agents offers three delivery options: an SSE (Server-Sent Events) stream at `GET /v1/sessions/{id}/events/stream`, a paginated list at `GET /v1/sessions/{id}/events`, and webhooks POSTed by Anthropic to an HTTPS endpoint. Webhooks report session state transitions using IDs only, so they do not supply the per-event field we need. We will read events through the SDK's `client.beta.sessions.events.stream()` and `client.beta.sessions.events.list()`, which take care of timeouts and retries.

*Signal.* Each persisted event includes `id`, `type`, and `processed_at`. The last is an ISO 8601 timestamp written once processing of the event completes. For an event we sent, it stays `null` as long as earlier events are ahead of it in the queue.

```python
def status(event: dict) -> str:
    # persisted events only
    return "queued" if event["processed_at"] is None else "processed"
```

*Exceptions.* We will not see a queued phase for `user.define_outcome`, `user.custom_tool_result`, or `user.tool_result`. The server processes those three upon receiving them, and their echoes come back with `processed_at` already set. The interface must not wait for a change from `null` on those types.

*Previews.* The stream also carries `event_start` and `event_delta`, which exist only on the stream. Of the common fields they have just the `id` of the event being previewed, so they must be routed away from `status()` and matched to their event by that `id`.